The dashboard for a coworking-space booking app shows exactly 20 machine identities, though the team has created far more, and the ones retired last quarter never appear. It fetches them from the Claude Admin API with one plain HTTP request.

Both symptoms come from defaults. The Workload Identity Federation (WIF) list endpoints for service accounts, federation issuers and federation rules return pages. `limit` sets the page size, from 1 to 100, and defaults to 20. To continue, the dashboard passes the response's `next_page` value as the `page` query parameter on the following request. Archived resources, the soft-deleted ones, stay hidden unless `include_archived=true` is passed.

```text
GET /v1/organizations/service_accounts?limit=100&include_archived=true
GET /v1/organizations/service_accounts?limit=100&include_archived=true&page={next_page}
```

Each request carries the API version header and an `org:admin` OAuth token, since these endpoints do not accept Admin API keys.